**Added a bunch of MCP servers and now Claude Code says my tools are over some limit. What do I set up?**

Configure tool search. That is the Claude Code feature to turn to when you see this message:

```
MCP tools exceed the API's limit
```

Check the exact wording first, because other messages about MCP (Model Context Protocol) tools have different causes. `N tools left out` beside a server in `/mcp` means the Anthropic API would reject those tools' input schemas. A message that a tool `is not sent to Claude` because of its name means the name is longer than the 128 characters the API accepts. Of these three messages, tool search is the answer for `MCP tools exceed the API's limit`.